After respondents have answered a Jotform survey, a user may want to see the ratings, check recommendation scores, pick out themes or read individual replies. Jotform's Survey Builder plugin for Claude covers this exploration of survey responses with one of its included items, which is named `survey-results`.